The Bash tool has a schema from Anthropic, yet on the Claude API the developer's code runs it, and a call to it arrives as a `tool_use` block. A user-defined tool such as `run_command` has those same two properties. Execution by the developer's code and a `tool_use` block in the response are what place both of them in one group, the client tools.